**We plan to manage Claude's Slack settings with Terraform. Once a value is applied through the API, is it "owned" by our pipeline?**

The pipeline doesn't gain ownership. Terraform is a supported reason to use the Claude Tag API, the beta API that lets Claude Enterprise organizations configure Claude Tag (Claude as a teammate in Slack). The settings it writes, though, are the same ones that people edit in claude.ai and in Slack.

Timing decides any conflict. The later change wins no matter which of the three places it came from, and an API-written value carries no extra weight. If a colleague edits a channel's instructions after your apply, the colleague's text is what stands. Expect drift from your configuration, or use Claude Tag read-only mode to stop most manual changes.